**How do I switch Claude Code to a different approval behavior? I bounce between the terminal and VS Code.**

What you want to change is the permission mode, the baseline approval behavior for a Claude Code session, and the control depends on where you are working. In the CLI, press `Shift+Tab` to cycle through modes. In VS Code there is a mode selector, and the Desktop app and claude.ai offer a mode selector as well. So for your setup, use the keyboard shortcut when you're in the terminal and the selector when you're in the editor. Claude Code's permission modes are `default`, `acceptEdits`, `plan`, `auto`, `dontAsk` and `bypassPermissions`.